A ski resort generates daily snow reports with the Claude API and is testing newer models to spend less. Two configurations have met the quality target, and the developer has lost track of which price the next test has to beat.

An eval-driven cost search answers this with an incumbent. The search space is a grid in which each cell is one model tier at one effort level. When a cell clears the quality floor, the eval score fixed before testing began, and is promoted, it becomes the incumbent, and its cost is written c*. Only the most recently promoted cell holds that title. Every later probe must be projected to cost less than c* before it is run. For the resort, the second promoted configuration replaces the first, and its cost is now the bar.